**So I keep typing `!` shell commands in Claude Code without noticing I've done it. Can the box I type in get a louder border when that happens?**

Yes. A Claude Code custom theme has two color tokens for the border of the input box. `promptBorder` sets the border color in general, and `bashBorder` sets it while you are entering a `!` shell command. Give them contrasting values in the `overrides` object of a theme file in `~/.claude/themes/`:

```json
{
  "base": "dark",
  "overrides": {
    "promptBorder": "#666666",
    "bashBorder": "#ff5555"
  }
}
```

Select the theme with `/theme`. The background behind `!` command entries in the transcript is a different token, `bashMessageBackgroundColor`.